Each round trip in a Claude API agent loop adds to the wait, and the pattern of calls tells you how to cut them. If every task opens with the same lookup, prefetch it. If results are long, return bigger pages. If several lookups don't depend on each other, hand them to subagents running a smaller model. And if a series of calls exists to produce a count, a filtered result or a total, use programmatic tool calling.